**Getting more consistent, accurate responses from Claude through delimiters**

A developer who wants steadier and more accurate output from Claude can help the model grasp two things: the layout of the prompt and the intent behind it. Delimiters, markers that fence off each part of the text, support both. In Claude prompts, XML tags play this role. Enclosing a block between `<sales_records>` and `</sales_records>`, for instance, shows Claude where that block starts and stops, so the structure and purpose of the prompt are easier for it to read.